# How to learn Claude Managed Agents from the Claude Cookbook, in order

Four stops in the Claude Cookbook, all published in April 2026, take a developer from a first Claude Managed Agents session to a production deployment.

**1. Start with the entry-point tutorial.** "Managed Agents tutorial: iterate on a failing test suite" is the intended way into the Claude Managed Agents API. You create an agent, an environment and a session, mount files, and work with the streaming event loop. The exercise is small: the agent fixes three bugs planted in a `calc.py` package.

**2. Apply file mounting to real work.** "Build a data analyst agent with Claude Managed Agents" uses a sandboxed environment and file mounting to turn a CSV into a narrative HTML report with interactive charts. A second recipe, "Build a Slack data analyst bot with Claude Managed Agents", moves the idea into chat. Someone mentions the bot with a CSV, the analysis report arrives in the thread, and multi-turn follow-ups stay on the same session.

**3. Learn to change a prompt safely.** Managed Agents versions prompts on the server. "Managed Agents tutorial: prompt versioning and rollback" creates v1, evaluates it against a labelled test set, ships v2, detects a regression and rolls back by pinning sessions to version 1. The calls involved are `agents.update` and version pinning on `sessions.create`.

**4. Prepare for production.** "Managed Agents tutorial: production setup" covers five topics:

- vault-backed MCP credentials
- the `session.status_idled` webhook pattern, which brings a human into the loop without a long-lived connection
- the `session.budget_reached` webhook
- `inference_geo` pinning for data residency
- the CRUD (create, read, update, delete) verbs of the resource lifecycle